# Briefing: Pre-Merge Checks for the Zoom Plugin

**Subject:** the nine-item maintenance checklist in CONTRIBUTING.md of the Zoom plugin, a partner-built Claude plugin in the GitHub repository anthropics/knowledge-work-plugins. It is meant for use before merging documentation or skill changes.

**Location and structure.** The edit has to be in the correct skill or product folder, and each skill directory keeps `SKILL.md` as its entrypoint. The guide's naming conventions tie canonical folder names to skills/start/SKILL.md. Its list includes `cobrowse-sdk`, `contact-center`, `general`, `meeting-sdk`, `oauth`, `phone`, `probe-sdk`, `rest-api`, `rivet-sdk`, `rtms`, `team-chat`, `ui-toolkit`, `video-sdk`, `virtual-agent`, `webhooks`, `websockets`, `zoom-apps-sdk` and `zoom-mcp`.

**Frontmatter.** The metadata block at the top of `SKILL.md` must still be accurate after the change. That covers `name` and `description`, plus any optional field in use, such as `triggers`, `argument-hint` or `user-invocable`.

**Credentials and machine details.** Where an example includes credentials, it references `.env` keys and does not hardcode values. Absolute paths local to one machine and machine-specific endpoints are never committed.

**Navigation.** A moved or renamed document requires updated cross-links in the relevant parent `SKILL.md` files. A new markdown file has to be reachable from at least one parent navigation file.

**Staleness.** Dead links and stale product claims are removed following any refactor or version update. Deprecations and renames get explicit tracking, for the stated purpose of keeping future updates migration-safe.